Anthropic's "Complete Guide to Building Skills for Claude" says that skills, meaning folders of instructions that teach Claude how to handle tasks, are powerful when a user has repeatable workflows. It gives four examples. These are generating frontend designs from specs, conducting research with consistent methodology, creating documents that follow a team's style guide, and orchestrating multi-step processes.